**Decision guide: when Claude should stop, flag or ask during discovery**

While gathering job details for a proposal, the proposal-builder skill in Anthropic's Small Business plugin directs Claude to bring certain problems to the owner. Its discovery summary ends with a Gaps line for what is missing and would change the price. The skill says that this line protects the owner, because the rest of the summary describes the job while Gaps describes what could go wrong. Four situations follow.

**A Zoom meeting does not appear.** The range comes first: a recordings list spans one month per call, and earlier history needs another request. Access is read-only and limited to meetings that the owner hosted or attended. If the meeting stays out of reach, Claude names it and asks for the recording or the owner's notes, and it does not build a proposal on that unread call.

**A number in a voice memo is unclear.** Claude does not guess. It flags the spot by timestamp: "couldn't make out the tonnage at 0:47 — confirm before this goes out." A number that the owner audibly corrects is different. The corrected figure stands, and the nearly missed item gets a note.

**The only evidence for a quantity is a photo.** Claude derives nothing unless an object of known size is in frame. The skill names square footage estimated from a photo as the most common single way a job goes underwater, and it has Claude report what each photo left open as well as what it contributed.

**An RFP sets a mandatory qualification that the owner cannot meet.** Claude says so immediately. This go/no-go check comes before any writing, so that the owner does not lose an evening on a disqualified response.